**A conversation about tuning Claude Fable 5.2**

**Junior engineer:** We picked Claude Fable 5.2 for demanding reasoning and long-horizon agentic work. Shouldn't I set effort to `max`?

**Senior engineer:** No. Effort controls how many tokens the model spends, and Claude Fable 5.2 offers all five levels: `low`, `medium`, `high`, `xhigh` and `max`. Begin at `high`, the API default. Most of the capability gain is already there, and above it the gains are uneven and depend on the task.

**Junior:** What is `max` for, then?

**Senior:** Measuring the model's ceiling, plus the rare job where time and tokens don't matter. At `max`, Claude Fable 5.2 disregards token cost. It's slower and pricier than `xhigh`, often for a small improvement.

**Junior:** When do I leave `high`?

**Senior:** Go up to `xhigh` for your hardest long-running coding and agentic work once you've measured a gain. Go down to `medium` or `low` where evals show quality holds. Adaptive thinking is always on, so effort is your main control for thinking depth, latency and cost.

**Junior:** We have settings from Claude Fable 5.1.

**Senior:** Don't copy them. Sweep the levels on our own evals. From `high` upward, set a large `max_tokens`, because it's a hard limit on thinking and response text together.

**Junior:** The replies feel long. Will `low` trim them?

**Senior:** Barely. On Claude Fable 5.2 you change length and tone in the prompt.

**Junior:** Can one conversation switch levels halfway?

**Senior:** On supported platforms, yes. A per-message `output_config` changes effort mid-conversation and preserves the prompt cache. Claude Opus 5.6 has per-message effort on supported platforms as well, and everything I've said about Claude Fable 5.2 holds for Claude Mythos 5.2.